Grace works in a company's contracts group and studies law part-time. She already described her employer while setting up another legal plugin, and she would rather not do it twice.

The cold-start-interview skill of the law-student plugin, in Anthropic's claude-for-legal repository, looks for a shared company profile at:

```
~/.claude/plugins/config/claude-for-legal/company-profile.md
```

If the file exists, the skill reads it and shows a one-line confirmation of her name, practice setting, company, industry and jurisdictions, ending "Right? (Or say 'update' to change the shared profile.)" Once she confirms, it skips the company questions and goes straight to the plugin-specific ones. If the file does not exist, the skill asks the company questions and writes the shared profile per the template at `references/company-profile-template.md` in the plugin root. It then says: "I've saved your company profile — the other legal plugins will read it and skip these questions."